Priya's team has a default model saved in its Claude Code settings, and her shell profile also exports a model variable. For one afternoon of tricky refactoring she wants a different model, and she has been editing the settings file and then changing it back.

The Claude Code command line has a flag for this. `--model` sets the model for the current session. It accepts a model alias, which is a short name such as `sonnet`, `opus`, `haiku`, or `fable`, and it also accepts a model's full name:

```bash
claude --model opus
claude --model claude-sonnet-5
```

The flag overrides both the `model` setting and the `ANTHROPIC_MODEL` environment variable. Priya can leave her settings file and her shell profile as they are, because the value on the command line wins for that session.